**Could I swap customer text for placeholders like `[USER]` in my request recordings and still trace why Claude Opus 5.5 drops earlier thinking?**

Placeholders would ruin the test. With preserved thinking (Opus 5.5 and later, among other models), each `thinking` block's `signature` records the system prompt, tools and messages that came before it, and the Claude API checks replayed blocks against what you send. That check compares bytes, so masking content invalidates the measurement.

A capture is therefore the conversation exactly as your end users had it, and you protect it through handling. Store it outside the repository or have version control ignore it, never commit it, and delete it when the investigation is finished.